A systems administrator at a game studio is writing a Java tool for routine account chores. Her list has three items: end a team member's logins on all devices, keep the studio's Claude Code configuration under central control, and work with outside storage.

Each item maps to a different release of the Anthropic Java SDK. Version 3.6.0 (2026-11-05) added support for signing organization members out everywhere. Version 3.11.0 (2026-11-19) added Claude Code managed settings to the Admin API. Version 3.13.0 (2026-11-23) added External Storage to the Admin API beta.

To cover the whole list she needs 3.13.0 or later. The External Storage part arrived as a beta feature, so she should treat that piece of the tool as depending on a beta interface. If she drops it, 3.11.0 is enough for the other two.